A microscopy researcher asks Claude to copy a collaborator's repository to his Mac. The repository holds analysis scripts and also a bundled Mac app for viewing images. The `git clone` command runs until it reaches the app, then fails with `Operation not permitted`.

He is using Claude Science (beta) with **Run directly on this Mac**. In that mode, and with remote control too, code runs in a sandbox that blocks some file names used by Mac apps, as a protection for the computer. The app in the repository is what stops the clone.

The fix is to leave the app out. He asks Claude to get the rest of the repository without the app, for example: "Get everything in this repository except the Mac app." That request covers the scripts he came for.